**I'm validating incoming MCP progress notifications and currently reject any without `total`. Is that right?**

That check is too strict, because `total` is optional. In the Model Context Protocol (MCP) spec 2026-07-28, `ProgressNotificationParams` is the params object of `notifications/progress`, and only two of its five fields are required:

```ts
interface ProgressNotificationParams {
  _meta?: NotificationMetaObject;
  progressToken: ProgressToken;
  progress: number;
  total?: number;
  message?: string;
}
```

Your validator should insist on `progressToken` (type `ProgressToken`) and `progress` (a number). It should accept notifications that omit `total` (a number), `message` (a string) or `_meta` (a `NotificationMetaObject`).